**Q: Enterprise org, Compliance API enabled, parent-level key, and the Security posture endpoint still gives 404. Why?**

Check whether the Security posture page in claude.ai Organization settings has been turned off for that organization. While it is off, the results endpoint returns 404 for the organization, and a key for the parent organization gets the same 404. That lasts until the page is turned on.

Confirm all three availability conditions too: the organization is on Claude Enterprise, Security posture is available to it, and its parent organization has the Compliance API enabled. For some organizations the endpoint returns 404 even when all three hold and the page has not been turned off, so code that loops over organizations should handle that response.